**What happens to multiple `system` messages scattered through a conversation when the OpenAI SDK is talking to Claude?**

Their positions are lost. The OpenAI SDK compatibility layer hoists every system and developer message out of the conversation and concatenates them, with a single newline between each, into the Claude API's top-level `system` field. Take this Python message list:

```python
messages = [
    {"role": "system", "content": "You are a helpful assistant."},
    {"role": "user", "content": "Who are you?"},
    {"role": "system", "content": "Answer in French."},
]
```

Both system texts end up in one string that comes ahead of every message, including the user turn that originally preceded the French instruction. To introduce system instructions partway through a conversation, use mid-conversation system messages in the native Claude API.